**Q: I'm studying how Anthropic's inbox-manager skill keeps its digest short. What does it deliberately omit?**

The inbox-manager skill in the Small Business plugin tells Claude to leave four things out of the email digest:

- **Subject lines in bulk.** A long list of subjects is "the problem restated."
- **Explanations of how the sorting worked.** The owner cares that the sorting is right, not how it was done.
- **Itemized contents of the handled bucket**, the mail already filed and archived. A count and categories are enough, and the owner can ask for more.
- **Confidence hedging on every item.**

Uncertainty is still reported, but narrowly. If Claude was unsure about one item, the skill tells it to say so on that item only.